GoPlus AgentGuard is a plugin listed in the Claude plugin marketplace on claude.com. Its listing sums it up in one line: "Security guard for AI agents — blocks malicious skills, prevents data leaks, protects secrets." That tagline makes three claims about the plugin, one about stopping malicious skills, one about keeping data from leaking and one about guarding secrets. The page also carries an "Add to Claude" link.